A firmware-manual generator hits its output limit partway through a chapter. The loop has already stored the partial reply, calls the API again with the history unchanged, and the request is rejected.

The agent runs `claude-haiku-5-5` with the advisor tool (beta, Messages API, header `advisor-tool-2026-03-01`), which lets it consult a stronger model. The failure comes from prefill: an assistant turn truncated by `max_tokens` and re-sent as the last message counts as one, and Claude 4.6 and later models reject prefill.

Two recoveries exist. The general one drops the truncated turn and retries with a higher `max_tokens`, shown in Python:

```python
if response.stop_reason == "max_tokens":
    messages.pop()  # remove the truncated assistant turn
    # retry with a higher max_tokens
```

The second applies only when the truncated turn contains no `tool_use` block. In that case the turn may stay in `messages`, followed by a new user message that continues the response.